`bootstrapUrl` ("Bootstrap config URL") is a string key in Claude Desktop on 3P, available since version 1.10628.0. It holds an HTTPS endpoint that returns a per-user JSON config overlay. Values in that response override local settings and become read-only. The key can be set only in an MDM profile or the local configuration file. The address below is a placeholder.

```json
{ "bootstrapUrl": "https://config.example.com/bootstrap" }
```